Sometimes a team has filled in its trade study matrix before any simulation reports or test data are available. A scored comparison of the design options can still be produced at that stage, provided it is plainly labeled as resting on judgment rather than analysis. The Claude for Manufacturing skill `trade-study-report` handles the case this way, marking the comparison judgment-based and not analysis-based.